**Streams: which limit?** Claude Managed Agents. Need the number that applies when my client opens one.

It's 1,200 requests per minute for your organization. Claude Managed Agents, which is in beta, classes stream as a read endpoint, in the same group as retrieve and list. When you budget read traffic, count requests that open streams together with requests that fetch a single resource or list several. The other endpoint limit, 300 requests per minute, covers create endpoints such as those for agents, sessions and environments, so it isn't the one to use for streams. Your organization's spend limits and usage-tier rate limits apply as well.